**Q: What does one item in `mcp_servers` look like? And can `name` be any string, like a sentence describing the server?**

Each item describes one connection for the MCP connector, the beta feature (flag `mcp-client-2025-11-20`) through which Claude calls tools on a remote MCP server from the Messages API:

```json
{"type": "url", "url": "<server URL>", "name": "<server-name>", "authorization_token": "<optional>"}
```

`type` is `"url"`, `url` is the server's address, `name` identifies the server, and `authorization_token` is optional.

A sentence makes a poor `name`. Keep it short and limit it to ASCII letters, digits, hyphens and underscores, as in `inventory_api` or `docs-search`. Names outside those rules, such as ones with spaces or accented characters, can return a 400 on Claude Opus 5.6 and Claude Sonnet 5.6.